**Q: Setting Notion aside, what does each of the other connectors bring to Tribe AI's Brand Voice plugin? I'm especially puzzled that a writing plugin talks to Figma.**

Figma supplies brand design systems; the README says color, typography and design tokens inform voice. The other five connectors in the Brand Voice plugin for Claude Cowork each cover a different kind of material. Atlassian provides deep Confluence search and Jira context for Atlassian-heavy enterprises. Box is cloud file storage, where official brand docs, shared decks and style guides often live. Microsoft 365 covers SharePoint, OneDrive, Outlook and Teams, giving access to enterprise document storage and email templates. Gong supplies sales call transcripts and analysis. Granola supplies transcripts and notes from sales, customer and strategy meetings.